# How to Generate a Zoom Meeting SDK Signature in Node.js

These steps follow the Meeting SDK authorization reference in the Zoom plugin (`partner-built/zoom-plugin` in Anthropic's `knowledge-work-plugins` repository). The result is a JWT (JSON Web Token) signature for a user who is joining a meeting.

**1. Get credentials.** Sign in at the Zoom Marketplace (marketplace.zoom.us) to obtain a Meeting SDK Key and Secret. The other prerequisite is server-side code that generates the signatures, which step 3 supplies.

**2. Check who is asking.** The reference's security guidelines say to validate the user before generating a signature, and not to generate one for unauthenticated users.

**3. Build and sign the payload on the server.** The Node.js example uses the `jsonwebtoken` package:

```javascript
const jwt = require('jsonwebtoken');

function generateSignature(sdkKey, sdkSecret, meetingNumber, role) {
  const iat = Math.floor(Date.now() / 1000) - 7200; // 2 hours ago
  const exp = Math.floor(Date.now() / 1000) + 10;   // 10 seconds from now

  const payload = {
    sdkKey: sdkKey,
    mn: meetingNumber,
    role: role,
    iat: iat,
    exp: exp,
    tokenExp: exp
  };

  return jwt.sign(payload, sdkSecret, { algorithm: 'HS256' });
}
```

The SDK Secret signs the payload with the `HS256` algorithm. The guidelines warn against exposing that secret in client code, so this function belongs on the server.

**4. Keep the expiry short.** The issued-at time `iat` is set 7200 seconds (2 hours) in the past, the expiration time `exp` is set 10 seconds from now, and the token expiration time `tokenExp` copies `exp`. These are the values that the reference recommends for security, and they match its guideline to use short expiry times rather than long-lived tokens.